Claude Code auto mode remained opt-in, as of August 7, 2026, for Enterprise users and for users who access Claude Code via the Claude API. Auto mode is the permission mode that routes each tool call through a classifier instead of prompting for approval. Anthropic said on that date that it planned to make auto mode the default for these users in the coming month, and that it would notify Enterprise admins before doing so.